The Anthropic managed Claude service on Google Cloud can be recognized by any of three signs. Your code uses the Python SDK client `AnthropicGoogleCloud`, your request URLs use the host `claude.googleapis.com`, or you have the option labeled Anthropic managed on the Claude Platform page of the Google Cloud console. The client appears in Python code like this:

```python
from anthropic import AnthropicGoogleCloud

client = AnthropicGoogleCloud()
```

Google Cloud also offers a second Claude service, Google managed, which has a different setup.